`client.messages.create()` in the Anthropic Python SDK sends the legal summarization request in Anthropic's example. It passes Claude Opus 5.6 as the model, a `max_tokens` of 16000, a `system` prompt describing a legal analyst, and one user message. The variable `prompt` holds the instructions and the sublease agreement. The summary is the text of the first content block whose type is `"text"`.

```python
import anthropic

client = anthropic.Anthropic()

response = client.messages.create(
    model="claude-opus-5-6",
    max_tokens=16000,
    system="You are a legal analyst specializing in real estate law, known for highly accurate and detailed summaries of sublease agreements.",
    messages=[
        {"role": "user", "content": prompt},
    ],
)

summary = next(block.text for block in response.content if block.type == "text")
```